**Making a partial read reveal the whole scope**

Error handling notes far down in a long API reference could go unnoticed if Claude only previews the file. Listing the file's headings at the very top addresses this, since even a partial read then tells Claude everything the file covers. Claude can follow up as needed, either by reading all of it or by jumping to one topic such as "Error handling patterns". For Agent Skills, the threshold is 100 lines: any reference file longer than that should begin with a table of contents, for example under a `## Contents` heading.